**Q: I set `limit` to 24 on the Claude usage report, thinking it would cap the whole result at 24 items, but there was more to fetch. What does it actually limit?**

It sets the page size, measured in time buckets. On the Admin API's `usage_report/messages` endpoint, a bucket is one slice of time whose length comes from `bucket_width`, and `limit` decides how many buckets each page returns. The remaining buckets are available on later pages.

```python
params = {
    "starting_at": start_time.strftime("%Y-%m-%dT%H:%M:%SZ"),
    "ending_at": end_time.strftime("%Y-%m-%dT%H:%M:%SZ"),
    "bucket_width": "1h",
    "group_by[]": ["model"],
    "limit": 24,
}
```

With hourly buckets and a limit of 24, a page equals one day. If `start_time` and `end_time` span three days, you receive 3 pages of 24 buckets, 72 in total. Each request allows at most 1440 buckets for `1m`, 168 for `1h` and 31 for `1d`.